REVIEW.md, the code-review instructions in Anthropic's anthropic-sdk-rust repository, lists three "Important" findings about behavior changes and fixes. A behavior change is reported if it still applies with the pull request's feature switched off. It is also reported if no test fails before the change and passes after it. A fix is reported when it was made to one copy of logic that exists more than once.